**Q: I'm new to grant reporting, and I'm using Claude to turn our program stats into charts for a grant officer. I honestly don't know what they look for. What should I highlight?**

Grant officers need evaluation data and sustainability metrics, so those two things should get the emphasis. That differs from what other groups respond to: major donors, for instance, seek impact narratives and return on investment.

When you upload your XLSX or CSV file to Claude, say that a grant officer is the primary audience and ask for visualizations that foreground evaluation and sustainability. Include time periods, program names, and the measurements that matter to the grant officer in the file, because more complete data gives Claude richer material to analyze.